**Q: The Ubersuggest plugin for Claude is one-off lookups only, correct? No tracking over time?**

That's mistaken, because projects and rank tracking are among its features. The Ubersuggest plugin's Claude marketplace listing says you can create projects, add tracked keywords and competitors, check ranking positions over time and review suggested SEO (search engine optimization) opportunities. Its tools include `create_project`, `get_project`, `add_project_keywords` and `add_project_competitors`. For instance, you could ask in plain language to create a project and add the keywords and competitors you want tracked. The listing states that the connector never deletes projects, and data access follows your Ubersuggest plan limits.